After an update, a platform engineer named Aisha finds that her company's credential helper script no longer sees the API address it used to read from its environment. Her organization sets that address in Anthropic's Enterprise Admin Console.

This was a deliberate change in Claude Code 2.1.336 (December 3, 2026). Managed hooks, managed MCP servers and credential helpers no longer get an `ANTHROPIC_BASE_URL` that an Enterprise Admin Console organization sets. Any of those three that read the organization's value from that variable cannot count on it, so Aisha needs to give her script the address another way.

The same release added rows to `/status` for organizations managed in the console. They show the AWS profile the organization chose and how its sign-in relates to the user's own `ANTHROPIC_BASE_URL`. Aisha can see both by running:

```
/status
```